**Where's the bucket name? I want to see which AWS bucket and region an External Storage points to when I list them with the Claude API.**

Look in `provider_config`, a nested object on each External Storage record. In the example response of the beta List External Storage endpoint (`GET /v1/organizations/external_storage`), an AWS-backed record has this configuration:

```json
"provider_config": {
  "account_id": "111122223333",
  "bucket_name": "acme-safety-retention",
  "region": "us-east-1",
  "type": "aws"
}
```

The `type` value `"aws"` names the provider, and `account_id`, `bucket_name` and `region` sit beside it. Keep this nested `type` apart from the record's top-level `type`, which is `"external_storage"` in the same example. The `account_id` is a quoted string even though it consists of digits.